Capping the number of fetches, permitting or blocking domains, excluding URLs found only in client-side tool results, enabling citations and limiting content length are all possible with the basic web fetch version in the Claude Messages API. The matching optional fields are `max_uses`, `allowed_domains` or `blocked_domains` (never both), `url_sources`, `citations` and `max_content_tokens`, set beside `"name": "web_fetch"` and a `type` like `web_fetch_20250910`. Bypassing the cache is done with `use_cache`, which needs `web_fetch_20260309` or later. Response inclusion control is done with `response_inclusion`, which needs `web_fetch_20260318` or later.